**Am I right that a plain dot product is enough for Voyage vectors, with no separate cosine step?**

Yes. Voyage AI embeddings are normalized to length 1, so the dot product and cosine similarity are the same. The retrieval example in the Claude Cookbooks embeddings guide relies on this with `voyage-2` vectors:

```python
import numpy as np

similarities = np.dot(doc_embds, query_embd)

retrieved_id = np.argmax(similarities)
print(documents[retrieved_id])
```

In this code, `doc_embds` holds the embeddings of the texts in the `documents` list, and `query_embd` is the embedding of the search query. The `np.dot` call yields one similarity score per document, and `np.argmax` returns the index of the highest score, which identifies the best match.